**I'm new to this. When the Zoom virtual agent hands a user off to support, how does my iPhone app find out, and what data does it get?**

The partner-built Zoom plugin in Anthropic's knowledge-work-plugins repository shows a support handoff pattern for iOS. A Swift string named `handoffScript` holds JavaScript, meant for injection, that listens for the `support_handoff` window event. When the event arrives, the script takes its `detail` property, turns it into a JSON string, and posts it to a native message handler that is also named `support_handoff`. Your app therefore receives the serialized `detail`, not the entire event object:

```swift
let handoffScript = """
window.addEventListener('support_handoff', (e) => {
  window.webkit.messageHandlers.support_handoff.postMessage(JSON.stringify(e.detail));
});
"""
```